**Surely unknown query parameters just get ignored?**

My assumption was that a misspelled filter on the Claude Compliance API would be dropped silently and I'd get unfiltered results. My request with `created_at[gte]` failed outright. Why?

**Answer:** That assumption doesn't hold here. The Compliance API rejects any query parameter that the endpoint doesn't define, and responds with a 400 `invalid_request_error`. The message tells you which parameter caused it. When the name is a near miss, such as brackets where a dot belongs or an array filter missing its `[]` suffix, the message also proposes the defined name:

```text
Unknown query parameter: 'created_at[gte]'. Did you mean 'created_at.gte'?
```

Rename the parameter to `created_at.gte` and resend the request.